A chief financial officer wants a Claude spending total that covers the whole agency. The tenant administrator has been messaging organization after organization, asking each to change its settings so that none drops out of the report.

One tenant-level change replaces those messages. In Claude for Government, the report reads its figures with a tenant usage key (beta), a key for usage and estimated cost across organizations through the Analytics API. An organization can be excluded from these keys by what is saved on its own **Config** page, but only while the tenant hasn't locked the **Tenant usage keys** setting on.

To lock it, the administrator opens the tenant **Config** page in the tenant admin portal, chooses **Must use this value** for **Tenant usage keys**, and saves. With the setting locked on, tenant usage keys read every organization.